**Q: Checking my understanding of the price/volume split in Anthropic's financial-statements skill: volume is measured at prior period rates and price at current period volume. Is that the convention?**

Yes. In the variance decomposition of the finance plugin's financial-statements skill, the volume/quantity effect is the change in volume at prior period rates, and the rate/price effect is the change in rate or price at current period volume. Two related drivers are defined alongside them. The mix effect is a shift in composition between items with different rates or margins. The timing effect is items shifting between periods, and the skill states that this is not a true change in run rate.